`{type, value}` entries make up the `limits` array that a workspace rate limit update sends to Claude's Rate Limits API (Admin API; not available on Claude Platform on AWS). The array needs at least one entry, and no limiter type may repeat. An integer `value` of zero or greater stores a workspace override, `null` removes the override, and any type missing from the array is untouched.

```json
{
  "limits": [
    { "type": "output_tokens_per_minute", "value": 200000 },
    { "type": "requests_per_minute", "value": null }
  ]
}
```

This body leaves `input_tokens_per_minute` as it was.